Which machine does what? A developer at a ski-rental shop asks this while planning an assistant that checks snow reports online and reserves equipment through a booking function the shop wrote. They had assumed that every piece would execute in the same place.

Claude Managed Agents (beta) splits the work. Anthropic's servers run the agent loop, which drives the agent from step to step, and they also run the two web tools, `web_search` and `web_fetch`. Session history is kept there as well, until the session is deleted. The booking function is a custom tool, and custom tools run in the developer's own application. So the snow-report lookups happen on Anthropic's side, while the shop hosts the reservation code itself. Securing that code is the shop's job, because the Managed Agents security settings do not cover custom tools.